**`access_denied`: check the app first**

`access_denied` has two causes that belong to the developer in Claude Platform OAuth linked billing (beta), and both should be ruled out first.

1. **Who can link** reads "only" after the developer's organization name, which means nobody can link. On the app's **Settings** tab, select **Any Claude user** and click **Save changes**.
2. The app isn't live, the person is missing from its **Test users** list, and they clicked the button returning to the app. Add them as a test user or publish the app.